**URL-sourced images and documents bypass your server's web settings**

Images and documents sent by URL fall outside the web and MCP settings of a self-hosted Claude Managed Agents server. The Claude API can load them from any site even when web tools are off, and a URL can carry data to the site it names. Check URLs in messages from untrusted sources before sending them to a session. An organization admin can also turn off images and PDFs by URL in the Claude Console, in the organization that owns the server's Developer API key. That setting applies to every application in the organization.